One developer scores an invoice-extraction service built on the Claude API with a loop that catches every exception and writes a 0. The script never crashes, yet nobody can say what the average means.

An eval runner, the program that executes test cases and records scores, has to tell infrastructure failures apart from model failures. The developer should check how it handles each of six events:

- a timeout
- an API or rate-limit error that remains after retries
- an output that cannot be parsed
- a response cut off at `max_tokens`
- a tool that threw
- a grader that itself failed

Silently scoring any of these as 0 and mixing it with real answers contaminates the headline score. Silently scoring one as a pass contaminates it as well, so flipping the default in the exception handler fixes nothing.